**A loop that should not need twenty turns**

A DevOps team's assistant checks 20 servers and fetches logs for any that report trouble. Currently Claude requests one check, the application replies, Claude reads the reply and requests the next. The job is really a loop with a condition inside it.

Programmatic tool calling on the Claude API fits this shape. It presents the team's tools to Claude as callable Python functions inside a code execution container, and it requires the code execution tool at version `code_execution_20260120` or later plus a supported model, such as Claude Opus 5.6.

The approach works because Claude is trained on large amounts of code. Chained calls, loops and conditionals become ordinary Python control flow, replacing a series of model round trips. One script can iterate over the servers, test each status and request logs only where needed.